# How to assemble a Message Batch request (beta endpoint)

These steps build a batch for the Claude Message Batches API, which handles many Messages API requests in one submission.

**1. Target the endpoint.** Send `POST /v1/messages/batches`.

**2. Add headers as needed.** The beta endpoint accepts four optional headers: `anthropic-version`, `anthropic-beta`, `anthropic-user-profile-id` and `anthropic-workspace-id`. The `anthropic-beta` header is an array, and the other three are strings.

**3. Build the `requests` array.** It needs between 1 and 100,000 entries. Give each entry a `custom_id` string and a `params` object with the Messages API parameters for that request. In the body below, `MODEL_ID` stands for the model you want to use.

```json
{
  "requests": [
    {
      "custom_id": "greeting-1",
      "params": {
        "model": "MODEL_ID",
        "max_tokens": 512,
        "messages": [{"role": "user", "content": "Hello, Claude"}]
      }
    }
  ]
}
```

**4. Fill in `messages`.** This array holds the prior turns of the conversation, each an object with a `role` and `content`. You can send one `user` message, as above, or several `user` and `assistant` messages, up to 100,000 messages in a single request. Claude models are trained on alternating `user` and `assistant` turns. If you send two turns with the same role in a row, they are combined into a single turn.

**5. Add a system prompt if you want one.** Use the top-level `system` parameter. "Top-level" here means the top of that request's `params`, beside `model` and `messages`, so each request in the batch carries its own system prompt.